**Q: I inherited a codebase and honestly don't know everything it's written in. How does the code-modernization plugin figure that out?**

That is Check 1 of the `modernize-preflight` command, called "Detect the stack". Claude is told to fingerprint the code in `legacy/$system`, the workspace path holding a copy of your system or a symlink to it, by looking at file extensions and manifests. From those it identifies the languages, the build system, and the deployment and config descriptors. It then reports what it found along with a rough file split, so you can see approximately how the files divide up.